**`stop_reason` and `stop_details` on `session.thread_status_idle`**

`session.thread_status_idle` is the Managed Agents event (beta, Claude API) for a thread that has yielded and awaits input. Its `stop_reason` object has one of five types, the same ones that the session-level `session.status_idle` event uses: `end_turn`, `requires_action`, `retries_exhausted`, `budget_reached` and `refusal`. Its `stop_details` field holds structured refusal information about why the thread stopped, and is `null` when there is nothing more to report. An abridged example:

```json
{
  "type": "session.thread_status_idle",
  "session_thread_id": "sthr_...",
  "stop_reason": { "type": "end_turn" },
  "stop_details": null
}
```